An event organizer is planning an industry breakfast and wants to invite senior finance people from mid-sized manufacturers in her city. She knows her criteria precisely, and she needs the result in rows and columns that she can pass to the colleague who sends invitations.

The `build-list` component of the RocketReach plugin for Claude Code and Cowork suits this job. It builds a list of either people or companies by applying filters, and the Claude marketplace listing names title, seniority, department, industry, company size, location "and more." Her criteria map directly onto those filters: seniority for the senior roles, department for finance, industry for manufacturing, company size for mid-sized firms, and location for her city. What comes back is a structured table that can be exported, so she has something to hand over.